**Higher effort levels and verification in Claude Code**

Effort level, the Claude Code setting that controls how much work Claude does on a request, changes how inclined Claude is to check its own work. According to Lydia Hallie's July 7, 2026 article "Choosing a Claude model and effort level in Claude Code," a higher level makes Claude more predisposed to test additional hypotheses or verify correctness. It generally does not cause Claude to artificially inflate usage on simple tasks. Hallie adds that Anthropic's team watches closely for "overthinking" during model training, since it degrades effectiveness.